**The briefing prompt**

The briefing prompt in AI Fluency for Scientists (beta), a Claude Academy course, follows up on a decision model, which is a table of criteria, weights and option scores that Claude has built. Such a model rests on assumptions, so the course recommends sending this in the same chat:

```
Prepare a short briefing to help me make this decision. Include the assumptions your model relies on, and the circumstances that, if true, would undermine those assumptions.
```

The model and the briefing inform the choice, but the person makes the final decision.